Mistakes are expensive, and every change has to be reviewed, logged, and approved: that is how Anthropic, on October 21, 2026, characterized the settings in which HCLTech's clients operate, including telecom and media, semiconductor, and mobility and public services. Anthropic said that bringing Claude into such work, with controls designed for those settings, was what its partnership with HCLTech was built to do.